A department headquarters oversees several sub-agencies, each with its own IT staff. The department's administrator wants to fund AI usage centrally and set a common starting configuration, but he has no wish to manage every sub-agency's employee accounts himself.

Anthropic describes administration in Claude for Government as matching how departments are organized. Department-level administrators allocate prepaid usage to sub-agencies, while each sub-agency manages its own users. Layered configuration sets defaults for the sub-agencies, including what Claude can connect to and which features are available. In his case, headquarters divides the prepaid usage and establishes the defaults, and the staff in each sub-agency handle their own people.